# Questions administrators ask about Claude Code settings

**Can managed settings come from a program?**
Yes. Managed settings are the ones an organization deploys, and `policyHelper` has Claude Code run an executable at startup to compute them. You name that executable in `policyHelper.path`.

**How do we control the helper's timing?**
`policyHelper.timeoutMs` determines how long Claude Code waits for the helper. For periodic updates, `policyHelper.refreshIntervalMs` runs the helper again in the background on an interval. All the `policyHelper` keys are restricted to managed settings.

**Can our own message appear in the plugin trust warning?**
`pluginTrustMessage` adds your text to that warning. Only managed settings can carry it.

**How do our mods get to run ahead of the ones users install?**
Use `prependPlugins`, which puts the organization's mods before every user-installed mod. It is accepted in managed settings and also in user settings (`~/.claude/settings.json`).

**Who can keep secrets away from sandboxed commands?**
The sandbox isolates Bash commands, and `sandbox.credentials` denies or masks credential files and variables for them. For an environment variable, the key is `sandbox.credentials.envVars`, which denies or masks it. For a credential file, `sandbox.credentials.files` blocks or masks reads inside the sandbox. Those three keys work in user, project (`.claude/settings.json`), local (`.claude/settings.local.json`) and managed settings alike.

**Do the AWS-specific credential keys have the same reach?**
No, they are limited to user or managed settings. `sandbox.credentials.awsPairs` takes AWS key variables with custom names and links them as a single credential for re-signing. `sandbox.credentials.sigv4` sets the outcome, failure or pass-through, for AWS requests that are streaming, presigned or SigV4A.